Page content that Claude reads through an application-run browser isn't kept by Anthropic beyond standard API handling, and the browser actions aren't executed by Anthropic, since the tool operates on the client side. This describes the data handling of the Claude Platform browser use tool, which has zero data retention (ZDR) eligibility, subject to restrictions for Covered Models.